Reading traffic logs, an operations engineer named Bashir sees three `tools/call` messages for one user question about the weather and suspects a retry bug.

The pattern matches the example flow of Model Context Protocol sampling with tools in protocol version `2026-07-28`, where a server requests LLM generations through a client that declared `sampling.tools`. The client's original `tools/call`, id 1, is answered with an `InputRequiredResult` holding a `sampling/createMessage` request. The client sends `tools/call` again as id 2, returning the LLM's `tool_use` response. The server runs the tools and issues another `InputRequiredResult` with the results. Then `tools/call` id 3 returns the final response. Each round uses a new id, so Bashir's three entries can be one exchange.

That protocol version also deprecates sampling. New implementations SHOULD NOT adopt it, and existing ones SHOULD migrate to integrating directly with LLM provider APIs.